A fashion marketplace sends Claude six product photos per request, all as links. Each block carries `"transformations": { "oversized_image": "error" }`, so a photo too large for the model is refused rather than shrunk. A request fails, and the developer can't find any pointer to the offending photo in the message.

This follows from how the photos were supplied. The Messages API checks images given by URL or file ID only after fetching their bytes. The resulting rejection has the usual wording about dimensions but lacks the leading position, so it doesn't identify which image failed. Position labels such as `messages.0.content.0` appear only for embedded base64 images. To have the error point at a specific block, the developer can embed the photos as base64:

```json
"source": { "type": "base64", "media_type": "image/png", "data": "..." }
```